History cleanup code that skips empty assistant turns, or turns truncated by `max_tokens`, can leave two results of one async tool call with no Claude response separating them. Reporting progress twice in a row produces the same arrangement. The Claude Messages API accepts several results for an async call only when Claude has responded between each pair, and otherwise returns a 400 error containing `each tool_use must have a single result`.